Ten minutes is the timeout that a non-streaming Claude Messages API request should not be expected to exceed. The component that validates this is the Anthropic SDK, and the validation covers Messages API requests sent without streaming. Work likely to run past that mark is a candidate for the streaming Messages API or the Message Batches API.